Grace published new signing keys an hour ago. She wants to know whether Anthropic has fetched her issuer's keys since then and, if it has not, when it will try next.

Three read-only values under `poll_status`, the live state of Anthropic's JWKS (JSON Web Key Set) polling, tell her. They come from the `anthropic_federation_issuers` data source in the Anthropic Terraform provider.

```hcl
data "anthropic_federation_issuers" "all" {}

output "polling" {
  value = { for i in data.anthropic_federation_issuers.all.items : i.id => i.poll_status }
}
```

`last_fetched_at` (String) is when the last successful fetch completed, so Grace can compare it with the time she published the keys. `consecutive_failures` (Number) counts consecutive fetch failures since the last success. `next_poll_at` (String) is when the next fetch is scheduled, and it is null if polling is paused.